After installing the Zoom plugin for Claude, a freelance mobile contractor looks through its slash workflows for one devoted to custom video calls on iPhones. He finds `/start` and `/debug-zoom` in the README, among others, and asks whether the iOS video guidance is something he calls up himself.

The partner-built Zoom plugin in Anthropic's knowledge-work-plugins repository keeps that guidance in the `zoom-video-sdk-ios` skill. The skill's front matter, the metadata block at the top of its SKILL.md file, marks it as not user-invocable and lists five trigger phrases:

```yaml
user-invocable: false
triggers:
  - "video sdk ios"
  - "zoom video ios"
  - "ios custom video"
  - "xcframework video sdk"
  - "ios video session"
```

So the skill is not set up for him to invoke directly. The phrases associated with it are those five, four of which contain "ios" and one of which contains "xcframework".